**Getting server log lines into an OpenTelemetry collector**

A team that wants log lines from its self-hosted Claude Managed Agents server to arrive at an OpenTelemetry collector has to ask for that export. Without it, the log goes to standard error and is picked up by whatever runs the server: Docker, Kubernetes, or a service manager. The export is an addition, so standard error continues to receive the log. Exported lines can identify people. The switch is `OTEL_LOGS_EXPORTER`, with the value `otlp`.